To put Claude into the solutions used by banks, hospitals, telecom companies, and manufacturers, Anthropic said on October 21, 2026 that it was partnering with a global technology company that serves those clients. The company was HCLTech. With the partnership, it entered the Claude Partner Network at the highest level, holding the title of Global Premier Partner.